`settings.environment_id` is a read-only string returned for a Claude Tag Slack channel by the `anthropic_beta_claude_tag_slack_channel` data source in the Anthropic Terraform provider (public beta). It holds one of two kinds of identifier. A value starting with `env_` is the environment that Claude's sessions run in. A value starting with `ccpool_` identifies a self-hosted runner pool.

```hcl
output "environment" {
  value = data.anthropic_beta_claude_tag_slack_channel.example.settings.environment_id
}
```